**I saved new mail settings on our self-hosted Claude Managed Agents server. They get picked up live, don't they?**

Saving isn't the last step. After you add the `mail` settings and set `CMA_MAIL__PASSWORD`, restart the self-hosted Claude Managed Agents server to apply them.

Timing deserves some thought, because a restart fails any risk detection check that is running at that moment. Those are the daily checks that look for new high-risk sessions.

On Docker Compose, the restart command is `docker compose up -d --force-recreate cma-server`. On Kubernetes, follow the procedure for applying a change to the settings file. Afterward, look for `risk detection digest email: on` in the startup log to confirm that the settings are in use.